Tomasz is a freelance translator juggling four clients, and his conversations with Claude have become a tangle. He keeps a handwritten list of which chat belongs to which job, and he still loses track of where he discussed a particular contract.

The Claude feature to look at is Projects. Projects can streamline a workflow with Claude by making conversations more organized and more efficient, which is exactly what his paper list is trying to achieve by hand. To learn how the feature works, Tomasz can open "Intro to Projects" on Claude Academy. It is listed among the "Start here" resources on the Academy's Claude page, and it teaches how Projects can streamline a person's workflow with Claude.